Dev is laying out message search results that appear inside Claude. He has been trying 13px, then 15px, then 17px by eye, and the text still looks out of step with the conversation around it.

His results view is an MCP App, an interactive interface within Claude's conversational flow, and it receives text size tokens from the host client as CSS custom properties. Each size has a matching line-height token:

| Size token | Value | Line-height token | Value |
| :- | :- | :- | :- |
| `font-text-xs-size` | `12px` | `font-text-xs-line-height` | `1.4` |
| `font-text-sm-size` | `14px` | `font-text-sm-line-height` | `1.4` |
| `font-text-md-size` | `16px` | `font-text-md-line-height` | `1.4` |
| `font-text-lg-size` | `20px` | `font-text-lg-line-height` | `1.25` |

Only the `lg` step has the tighter 1.25 line height. Dev pairs each size with its own line height, for example `md` for message text and `xs` for timestamps:

```css
.message {
  font-size: var(--font-text-md-size);
  line-height: var(--font-text-md-line-height);
}
```